**Q: How many API calls stand between an empty Python file and a running Claude Managed Agents session?**

Three, all under the `client.beta` namespace of the `anthropic` Python SDK. You create an environment, you create an agent, and then you create a session that joins them through its `agent` and `environment_id` parameters. The session call depends on the agent already existing, so it comes last.

```python
import anthropic

client = anthropic.Anthropic()

environment = client.beta.environments.create(
    name="my-dev-env",
    config={
        "type": "cloud",
        "networking": {"type": "limited", "allow_package_managers": True, "allow_mcp_servers": True},
    },
)
agent = client.beta.agents.create(
    name="Coding Assistant",
    model="claude-opus-5-6",
    tools=[
        {
            "type": "agent_toolset_20260401",
            "default_config": {"enabled": True, "permission_policy": {"type": "auto"}},
            "configs": [
                {"name": "web_fetch", "enabled": False},
                {"name": "web_search", "enabled": False},
            ],
        },
    ],
)
session = client.beta.sessions.create(
    agent=agent.id,
    environment_id=environment.id,
    async_tools={"type": "enabled"},
)
```

Agents persist, so in production the agent creation belongs in setup and later runs reuse the stored ID.